A real-estate software team wants to rebuild a gallery of the floor plans and PDF brochures that staff attached while working in Cowork. Their export script looks for file bytes in each message and saves nothing.

The Compliance API's local session messages endpoint, which gives Claude Enterprise organizations transcripts of sessions run on users' machines, doesn't return images, PDFs, or other binary or structured blocks. Each one is replaced by a `text` block reading `[<block type> content not shown]`, with `truncated` set to `true`. An attached image looks like this:

```json
{
  "type": "text",
  "text": "[image content not shown]",
  "truncated": true
}
```

The gallery can't be built from this endpoint. The placeholders still mark where in the conversation an attachment occurred and name its block type, so the team can count them and should keep them out of any statistics about typed text.